The Wyoming row of `STATES.md`, the Medicaid policy checklist in the `anthropics/healthcare` fraud-detection skill, describes a fiscal-agent portal run by Acentra. It publishes three monolithic PDFs organized by claim type: CMS-1500, Institutional and Dental. Their filenames are versioned quarterly. Since there is no separate file for each service, per-service policy is addressed with `#page=` anchors that point to the relevant chapter. Curl returns 200 and no login is needed.